**Q: Does claude-tag-oncall go through the pasted alert first and only then query our tools, or the other way round?**

Neither order is what the plugin prescribes. The claude-tag-oncall plugin, Anthropic's set of oncall skills for @Claude in Slack, counts two things as data signals and treats both as important. One is data already in hand: the alert's text, whatever people have pasted, and posts from bots. The other is access through connectors, the tool connections a workspace admin sets up for Claude. The plugin has Claude read what it already holds while it pulls the live signal through whichever connectors it can reach, rather than using one only after the other.